**Comparing transcripts and diffs across eval rounds**

Reading two transcripts side by side, following scores on trend charts, or reviewing the diff behind a given round are all possible from a single page during a `/claude-api hillclimb` run in the claude-api skill. The same page carries an exec-summary table. It is a self-contained `report.html` stored in the run's flow directory, `.claude/hillclimb/<flow>/`, and the script that generates this version of it is the full viewer, `build-report.mjs`.